**Can I stream partial output to Claude while a slow tool is still running?**

*My `run_tests` tool takes several minutes. I already answered the call with `status: "running"`. Is the next result required to be the final one?*

No. With async tools on the Claude Messages API, where you answer a slow call immediately and deliver its result later, a late result can itself be a running result. Send another `tool_result` block that carries the original call's `tool_use_id` and keeps `status: "running"`:

```json
{
  "type": "tool_result",
  "tool_use_id": "toolu_01",
  "content": "Job 12: 120 of 228 tests done so far. FAILED test_login",
  "status": "running"
}
```

This works as a progress update: Claude receives the output so far, and the call remains open until you send its final result.